**Q: So Wolfram Alpha hands back this wall of GDP numbers and unemployment rates and whatnot. I'm worried Claude will just dump all of that on my users. What actually happened when someone tried it?**

The Claude Cookbook recipe "Using the Wolfram Alpha LLM API as a tool with Claude" (April 3, 2024) records one such run. Its Anthropic Python SDK code sets the model to `claude-haiku-5-5`. Asked for the five largest countries by population, Claude received the long raw tool result and replied briefly. The reply was a numbered list: India 1.43 billion, China 1.43 billion, United States 340 million, Indonesia 278 million, Pakistan 241 million. A short summary followed, giving the combined total of about 3.71 billion people. GDP, employment and other unrelated data were omitted. That is one example's output, so check the replies to your own queries too.